**I'm defining a type for the Get Compliance Role response. Which fields does it need?**

Five: `id`, `created_at`, `description`, `name` and `updated_at`. The Claude API returns them in one role object from `GET /v1/compliance/organizations/{org_uuid}/roles/{role_id}`. The fields `id`, `description` and `name` are strings, while `created_at` and `updated_at` are each a date-time string or null. A 200 response has this shape:

```json
{
  "id": "rbac_role_01SGBg3kEnZrdsVR2QmyJbvD",
  "created_at": "2025-03-12T18:22:41.123456Z",
  "description": "Full administrative access to organization settings and members",
  "name": "Organization Admin",
  "updated_at": "2025-03-14T09:05:17.456789Z"
}
```

All five sit at the top level of the JSON object.